Opening a desktop app made from a Claude artifact requires being online and being signed in to Claude, so someone who is offline or signed out cannot open it. Anthropic stated this requirement on November 24, 2026, when it announced the beta feature in Claude for Mac and Windows that produces such apps, "Install as app."